Counting tokens while testing Claude with the OpenAI SDK works at the level of totals. Anthropic's compatibility layer for the Claude API fills in the prompt count, the completion count and the overall count, under the names `usage.prompt_tokens`, `usage.completion_tokens` and `usage.total_tokens`. A report that looks for itemized figures gets nothing back, because the layer leaves `usage.prompt_tokens_details` and `usage.completion_tokens_details` empty on every response.